**The User role in the Claude Console**

User is one of the six roles in the Claude Console's role-based access system. A person with this role can only use the playground and view MCP tunnels. Three kinds of information are off limits to the role: API keys, usage logs, and billing details. A User cannot view any of them.